Yuki maintains a mobile app's mockups in Figma and is tired of copying hex codes and button sizes into a chat so that they can be checked for accessibility. The accessibility-review skill, from the Design plugin in Anthropic's knowledge-work-plugins repository, covers this case, on the condition that a design tool connector is connected. The skill refers to that connector with the placeholder `~~design tool`.

With the connector in place, the skill tells Claude to inspect color values, font sizes and touch targets directly from Figma. It also tells Claude to check component ARIA roles and keyboard behavior in the design spec. These values feed the WCAG 2.1 AA audit, whose quick reference sets contrast at 4.5:1 or more for normal text and touch targets at 44x44 CSS pixels or more. The skill's argument can also be a URL or a description instead of a Figma link.